**Decision guide: does CoSens match the job?**

CoSens appears among the plugins in the Claude marketplace under the description "CoSens Memory and RSI." The questions below match common needs to what its listing says the plugin offers.

**Do you want context that can be kept and brought back?** Recalling and saving durable context is the first purpose the listing names.

**Is there a long file that should be searchable later?** Uploading documents is the second purpose, and the document skill handles it. That skill instructs Claude to send long files and documents to cosens through the `document_upload` tool, after which they are searchable memory. The instruction covers authorized files, so check that the file is authorized before choosing this route.

**Would a method from earlier work help with a new task?** The third purpose is reusing Recipes, which the listing says are learned from completed work. The workflow skill addresses this need, and it has two parts. Before a task, Claude is told to reuse Recipes by means of the CoSens RSI tools. Claude is also told to use those tools to learn reusable methods.

**Do you need to know which service the plugin reaches?** Its connector, named Cosens, connects to rsi.cosens.ai.

To choose between the two skills above, look at what you have in hand. An authorized long document calls for document, and a task that an existing Recipe could serve calls for workflow.